Better output from Claude can come from describing that output precisely. When asking Claude Haiku 4.5, or a Claude 4.6 or later model, to compare two libraries, spell out the format (a table, say) and the constraints (only licensing and install size, for example). These current models respond well to instructions that are clear and explicit, so naming the shape and limits of the answer can improve it. The name Anthropic gives this general prompting principle is "Be clear and direct."